A faulty switch has been replaced, and the site reliability engineer on shift has a dozen open pages from it. He wants to claim one that still needs watching and close the rest together.

In PagerDuty's API, as described by the `pagerduty-api` skill in Anthropic's `claude-tag-plugins` repository, `PUT /incidents/{id}` updates one incident and requires a `From:` header. The `incident` object has type `incident_reference`:

```json
{"incident":{"type":"incident_reference","status":"acknowledged"}}
```

`status` can be `acknowledged` or `resolved`. The same object can also carry `urgency`, `escalation_level`, `assignments`, `priority`, `title` and `resolution`.

For the rest, `PUT /incidents` without an ID performs a bulk update. Each incident is identified inside the body, which has this shape:

```
{"incidents":[{"id","type":"incident_reference","status",...},...]}
```